A platform architect at a hospital system wants every AI coding session to run through the cloud vendor that already hosts the hospital's infrastructure. She expects the HIPAA setup in the hospital's Claude Enterprise organization to follow those sessions.

It doesn't. In an organization with the HIPAA configuration applied, Claude Code through Amazon Bedrock, Google Cloud's Agent Platform, or Microsoft Foundry is available, but those sessions run without the HIPAA configuration and are not covered under Anthropic's Business Associate Agreement (BAA). Claude Code (local mode) is covered only when Claude Code connects directly to Anthropic, not through a cloud provider or gateway. Members must keep protected health information (PHI) out of the cloud provider sessions. Work with PHI belongs in the Code tab of Claude Desktop, once an Owner turns it on, or in the terminal with a Claude Enterprise sign-in and a direct connection.